Rashid, a systems administrator, has a habit that serves him well: bots get service accounts, and humans get personal tokens. When his engineering director asks him to let Claude file Asana tasks from team channels, he reaches for an Asana service account token without a second thought.

The Asana connector in Claude Tag is a case for setting that habit aside. Per Asana's guidance, service account tokens should be avoided, because they carry organization-wide access. The recommended credential is a personal access token created from a dedicated Asana seat for Claude, and this holds on every Asana plan. Rashid gives that seat access to only the projects and teams Claude needs, which keeps its reach far narrower than the whole organization. He then enters the seat's token under **Claude's personal access token** when he adds the Asana connector in **Organization settings > Claude Tag > Claude's connectors**.